ListMemories lists the contents of a memory store in Claude Managed Agents (beta), where each memory is a text document located at a `path`:

```
GET /v1/memory_stores/{memory_store_id}/memories
```

Each returned item has one of two types, `Memory` or `MemoryPrefix`, so code that reads the list has to handle both. The results can be filtered with `path_prefix` and `depth`.